Reports from teams trying her Model Context Protocol (MCP) extension reach Chidinma through chat threads, emails and hallway conversations. She keeps them in a private notebook and wonders how she will later prove that anyone uses the design.

SEP-3392 (Extension Lifecycle, created 2026-09-25) recommends a known-implementations list. Extension Maintainers of a Beta extension, the stage meant for real usage, SHOULD maintain a public list of known implementations together with the feedback received from them. This list is the evidence for the next stage. If the extension aims for Stable, the second Extensions Track SEP MUST show through the list that the extension has been in real use. Chidinma, as an Extension Maintainer named in the repository's `MAINTAINERS.md`, should turn her notebook into a public list and add each implementation and its feedback as it arrives.